**A developer asks:** I keep exporting `ANTHROPIC_BASE_URL` before calling the Claude API with `ant`. Can a profile hold URL settings for me, and if so, which ones?

**An expert answers:** It can hold two that `ant profile set` edits: `base_url` and `console_url`.

```bash
ant profile set base_url <url> --profile other-ws
ant profile set console_url <url> --profile other-ws
```

The profile's `base_url` matters when you pass `--profile`. With the latest version of `ant`, and unless you pipe a key or token to the command, requests made with `--profile` ignore `ANTHROPIC_BASE_URL`. They go to `--base-url` if you pass it, otherwise to the profile's `base_url`, and to `https://api.anthropic.com` if the profile has none.